Picture a support assistant on a slow uplink that has built up a long history with large payloads and makes call after call to the Claude API, always adding to the end of the conversation. If the user's pauses and the assistant's tool runs are brief enough that each call arrives before a thread would lapse, this workload is a strong candidate for message threads, which spare every follow-up call from sending the accumulated history again.